**Reading a key inventory: what the scope list says about a Claude admin key**

An inventory of Enterprise Admin API keys, the credentials that programs use to manage and report on a Claude Enterprise organization, is easiest to read by scope. A scope is a permission chosen when the key is created. Four sample entries show what the scopes reveal.

**Entry 1: Compliance API scopes and nothing else.** This key also goes by the name Compliance Access Key. To create another like it, enable the Compliance API first.

**Entry 2: `read:analytics` alone, created in claude.ai.** Its other name is Analytics API key. The prerequisite is access to the Claude Enterprise Analytics API, obtained before the key is created. Like any new key from claude.ai, it covers one organization.

**Entry 3: `read:analytics` at the parent organization level.** This key reports usage and cost across the parent organization. It exists only with Centralized Management and needs at least one organization on the Claude Enterprise plan. A parent organization owner or admin makes it on the API keys page of admin.claude.com by clicking **Create key**, naming it, and selecting `read:analytics`.

**Entry 4: `read:org_audit`.** A replacement created under Centralized Management selects four scopes instead of this one: `read:compliance_activities`, `read:compliance_user_data`, `read:compliance_org_data`, and `read:rbac_groups`. A program that reads members, invites, or custom roles also needs a `read:members` key in each organization.

The names in entries 1 and 2 depend on the word "only". They describe keys limited to those scopes, and both remain Enterprise Admin API keys.